**Q: I have a Claude Console organization, so I assumed every `/v1/organizations/...` endpoint was open to me. Can I upload plugins with `POST /v1/organizations/plugins`?**

No. That endpoint, Create Plugin, belongs to the Claude Plugins API, and the Plugins API is restricted to Claude Enterprise organizations. A Claude Platform organization (the kind managed in Claude Console) does not have it. There is a second exclusion to check as well: an organization with HIPAA readiness enabled cannot use the Plugins API either. Both restrictions cover the Plugins API as a whole, so they are not a quirk of the create call. To upload a Plugin this way, you need a Claude Enterprise organization without HIPAA readiness enabled.